# Decision guide: what to schedule and what to output with the Anthropic Terraform provider

Teams that manage agents with the Anthropic Terraform provider often want something to happen repeatedly or on demand. The right tool depends on what that something is.

**Agent sessions should start on a timetable.** Use a scheduled deployment. A session can't be declared in the configuration, because the provider doesn't treat sessions as resources.

**Your application should start a session when it chooses.** Expose the inputs as Terraform outputs. The agent's `id` and the `environment_id` are mandatory for a session. The agent's `version`, the `vault_ids` and the memory stores mounted as `resources` are optional, so output them if the session names them.

**You want the session request ready-made.** Copy the pattern in `managed-agents/coding-agent`, an example in the GitHub repository `anthropics/terraform-provider-anthropic`. Its `session_request` output holds the complete request body. Print it with the command below, and pass the result to the SDK method that creates a session:

```bash
terraform output -raw session_request
```

**You want to notice edits made outside Terraform.** Such edits are called drift. Put `terraform plan` on a schedule to detect them, and add `terraform plan -refresh-only` to that same schedule.

**You want to see a federation rule enabled in another workspace.** The command for this is `terraform plan -refresh-only`. Timing matters, since it shows the change only provided that `terraform apply` hasn't run between the change and your check.